A shell alias that appends `--profile payroll` to every `ant` command is how one engineer has been pointing Anthropic's CLI at the right Claude Platform workspace. He moved full-time to a payroll-questions chatbot last month, and the alias is missing whenever he opens a different shell.

What he wants is a new default profile. A profile is a named, saved login, and one command changes which of them `ant` uses by default:

```sh
ant profile activate payroll
ant models list
```

The second command now runs under `payroll` with no flag, and the alias can go. `ant profile list` marks the active profile with `*`, which confirms the switch. The active profile comes last in the CLI's credential order, so an exported `ANTHROPIC_API_KEY`, `ANTHROPIC_AUTH_TOKEN` or `ANTHROPIC_PROFILE` still outranks it.